**Get Bundle Repositories: why its omissions matter**

Get Bundle Repositories lists a Bundle's write access and read-only repositories in the Claude Tag API (beta, Claude Enterprise organizations only). The access it skips falls into two risk groups. The first group can be write access: a personal account's repositories, and anything reached through a GitHub Enterprise host that uses a port other than 443 or is set up twice. The second group can revive: access to a disconnected GitHub organization, or to a repository that the GitHub App stopped reaching, can work and be listed again if the connection or the repository comes back.